**A jump in reported Claude Code cost after an upgrade**

Cost totals on an OpenTelemetry dashboard can rise when an organization moves Claude Code to v2.1.326 or newer. From that version, requests that Claude Code itself makes to the auto mode classifier are counted, provided the session uses credentials like an Enterprise `/login` sign-in, a cloud account, or an API key. The affected counter grows after API requests and is named `claude_code.cost.usage`.